**What is the Checkout.com plugin for Claude meant to do, and how do I add it?**

The Checkout.com plugin is listed in the Claude marketplace on claude.com, at https://claude.com/marketplace/plugins/checkout-com. Its one-line description reads "Investigate, troubleshoot, and understand payment operations." To add it, follow the "Add to Claude" link on that listing page, which opens in a new tab. The listing calls what the plugin supplies the Checkout.com MCP, and says that it gives direct access to documentation, guidance and operational tools for onboarding and for investigating payments in natural language.